**Q: Just hooked Find Your Great up to Claude and I'm staring at an empty chat box. What kinds of things are people supposed to ask it?**

The Claude marketplace listing for Find Your Great, a connector that lets Claude read a record of your work, suggests five prompts:

- "What did I work on this week?"
- "How are my evaluation scores trending?"
- "Draft an impact update for my manager covering the last two weeks."
- "What decisions did I make on the authentication project, and why?"
- "Where did my time actually go last quarter?"

They range from a recap of the week and a look at score trends to a drafted manager update, the reasoning behind project decisions and a review of a quarter's time.